**Q: We want our Windows client on the Zoom Video SDK to pass little custom messages around, and maybe support ordinary phone calls too. Which examples should we read?**

A: Three official samples cover this, grouped under communication in the samples guide of the Zoom plugin for Claude. VSDK_CommandChannel handles custom messaging: it sends and receives custom commands, and the guide lists it at 60 messages per second. The other two deal with PSTN, meaning telephone calls. VSDK_CallIn shows PSTN phone dial-in support, and VSDK_Callout shows PSTN phone dial-out support. Mind the capitalization of the names when you search Zoom's repository, https://github.com/zoom/videosdk-windows-rawdata-sample, since the guide writes them as CallIn and Callout.